Halfway through a session, a vineyard's ordering agent moves from browsing barrel suppliers to placing an order, and its developer would like to tighten the rules on the live object. She also maintains a TypeScript twin of the Python code and keeps mistyping setting names.

The browser and computer toolsets, in beta in both Anthropic SDKs, fix their constructor options when the instance is built. No option can be changed afterward, so the rules she wants have to be passed at construction. The options mean the same thing in each language, and only some spellings change:

| Python | TypeScript |
| --- | --- |
| `configs` | `configs` |
| `confirm` | `confirm` |
| `url_policy` | `urlPolicy` |
| `file_policy` | `filePolicy` |
| `tool_configs` | `toolConfigs` |
| `_browser_state` method | `browserState` |

The browser class accepts all six. The computer class accepts only `configs`, `confirm` and `tool_configs` / `toolConfigs`.